`managed_settings_resolved` is the Claude Code OpenTelemetry event that shows which managed settings sources a machine runs on, whether its policy helper is healthy, and why a machine refused to start. Its key attributes are `managed_settings.trigger`, `managed_settings.sources`, `managed_settings.source_behavior`, `managed_settings.helper.state`, and `error.type`. Setting `OTEL_LOG_MANAGED_SETTINGS=1` adds two more: `managed_settings.settings` and `managed_settings.resolved_sha256`.